**Decision guide: ID token or access token for Claude Code gateway sign-in**

Claude Code v2.1.347 and later supports the managed setting `inferenceIdpOidc`, which has developers sign in to an LLM gateway with their company accounts. Its `bearerTokenType` field decides which token Claude Code sends to the gateway, and the choice depends on the token's audience, meaning the party that the token is issued for.

**Keep `"id_token"` when the audience should be your client ID.** This is the default, so the field can be omitted. If you also omit `scopes`, Claude Code requests `openid profile email offline_access`.

**Choose `"access_token"` when the audience should be the gateway.** Three other fields then deserve attention:

- `scopes` becomes required. It is one string with the scope names separated by spaces.
- `appendOfflineAccess` is a Boolean that controls whether `offline_access` is added to `scopes`. It defaults to `true`, so set it to `false` if you do not want that scope added.
- `resource` is a string that names the gateway the access token is for. Claude Code sends it as an RFC 8707 resource indicator.

**Decide the redirect address separately.** The `redirectHost` field accepts `"127.0.0.1"`, the default, or `"localhost"`. Without `redirectPort`, Claude Code picks a free port for each sign-in; give the field a number to fix the port.

This object selects the access token, with placeholders for your own values:

```json
{
  "inferenceIdpOidc": {
    "clientId": "YOUR_CLIENT_ID",
    "issuer": "https://login.microsoftonline.com/YOUR_TENANT_ID/v2.0",
    "bearerTokenType": "access_token",
    "scopes": "YOUR_GATEWAY_SCOPE",
    "resource": "YOUR_GATEWAY_RESOURCE"
  }
}
```